A platform engineer at a logistics firm has cloned Anthropic's `anthropics/claude-quickstarts` repository and wants to know which model will answer once she starts the example that runs agent tools in Docker on her own machines, and where that choice is written down.

The answer is one file. The Docker self-hosted sandbox demo, in `managed-agents/self-hosted-sandboxes/docker`, defines its agent in `agents/sandbox-demo.md`. The frontmatter, the YAML block at the top of that Markdown file, gives the agent's identity:

```yaml
name: Self-hosted sandbox demo
description: A general assistant whose tools run in a Docker container you host
model: claude-opus-5-5
```

So the agent is called "Self-hosted sandbox demo", it is a general assistant, and it uses `claude-opus-5-5`. Its tools execute in a container she hosts, with one short-lived Docker container started for each session.